**Q: Clicked a link in Claude's search answer. Dead. Normal?**

It can happen. A listed limitation of web search, the feature that lets Claude in the Claude apps ground its answers in live web content, is that website links may occasionally not function. Claude's responses from a search include direct citations and source links for further reading, and now and then a link may fail to work. If the information is important, cross-reference the other sources that Claude cited, and use authoritative sources for any critical decision. You can also ask Claude for multiple sources, since it can gather and synthesize information from several of them.